**Structured outputs and strict tools on Claude Sonnet 5.6**

Structured outputs and strict tools both rely on schemas that you supply, and both bring two steps to a Messages API migration to Claude Sonnet 5.6 from any model. First, handle output that fails your schema. Second, remove nonstandard keywords from those schemas. A third step depends on where you start: code from Claude Sonnet 4.5 or Claude Haiku 4.5 must replace the `output_format` parameter.